Which Claude model consumed the most tokens in Claude Code on a given day, and how much cache activity was involved? The Claude Code Analytics API, part of the Admin API, answers by listing each model used in a record with four token counts of its own. Input and output are `tokens.input` and `tokens.output`; cache-related usage is `tokens.cache_read` and `tokens.cache_creation`. The identifier, for instance `claude-opus-5`, is in `model`, and the list that holds these entries is `model_breakdown`.